**Commands, Agents and Skills in a Claude Code Plugin Compared**

The plugin-structure skill, part of Anthropic's plugin-dev plugin, describes three Markdown-based component types. All three carry YAML frontmatter at the top of the file and all three are discovered automatically, but they differ in location, fields and use.

| | Commands | Agents | Skills |
|---|---|---|---|
| Location | `commands/` | `agents/` | one subdirectory per skill in `skills/` |
| What loads automatically | all `.md` files | all `.md` files | all `SKILL.md` files in skill subdirectories |
| Frontmatter shown | `name`, `description` | `description`, `capabilities` | `name`, `description`, `version` |
| Body | implementation instructions | detailed agent instructions and knowledge | skill instructions and guidance |

Commands become native slash commands in Claude Code. In the skill's example, `review.md` gives `/review`, `test.md` gives `/test` and `deploy.md` gives `/deploy`.

Agents are subagent definitions. Their `description` states the agent's role and expertise, and `capabilities` lists specific tasks. There are two routes to running one: a user can invoke it manually, or Claude Code selects it automatically based on task context.

Skills are the type organized as directories rather than single files. Beside `SKILL.md`, a skill can hold scripts, references, examples or assets in subdirectories, as the sample `api-testing/` skill does with `scripts/test-runner.py` and `references/api-spec.md`. The `description` field of a skill says when to use it, and Claude Code activates the skill autonomously when the context of a task matches that description.